`/claude-api build-eval`, the claude-api skill's workflow for building an eval of a Claude application, ends each run by handing the user `report.html`. A report builder script shipped for the skill generates that page from the files the eval runner wrote. The raw JSON results feed the builder and are never what the user is shown, and a hand-rolled HTML index is not an accepted substitute. The format changes only when neither `node` nor `bun` is installed to run the builder, in which case a markdown table stands in.